Friday afternoon was set aside for a form, but the engineer behind a shipyard's internal maintenance planner finds she can answer almost none of it alone. The form is the application for Enterprise Frontier Safeguards (EFS, in beta) in Anthropic's Verification Portal, and most of its answers sit with other teams, so requests should go out early.

Her own part is a government ID and a selfie, needed only if she hasn't verified her identity in the portal. Legal supplies the legal name and addresses, the registration country, number and date, and the majority owner along with any record of ownership. Finance supplies at least one publicly available figure with its source: revenue, valuation, funding raised or number of employees. Public bodies and universities give somewhat different details. Cloud admins, Product and Security contribute further answers.